Claude's web search is typically used for checking the weather, getting info about a specific company, retrieving recent news headlines, and getting up-to-date details like "who won the Lakers game last night?" These are all straightforward, factual queries that can be answered with one or two tool calls, meaning one or two uses of a tool such as a search.